Rafael supports a team whose Claude Code installs fetch no flags. After an update, he wants to test whether one of their claude.ai connectors behaves differently because of the protocol version it agrees on when it connects, and he wants a way back to the earlier behavior for comparison.

Claude.ai connectors speak MCP (Model Context Protocol). Claude Code 2.1.295 (October 8, 2026) changed them to negotiate MCP protocol version 2026-07-28 by default on installs that fetch no flags. The opt-out is the value `legacy` for `MCP_PROTOCOL_NEGOTIATION`:

```bash
MCP_PROTOCOL_NEGOTIATION=legacy claude
```

Rafael starts one session with the variable and one without it, then compares the connector's behavior. Without the opt-out, his team's installs on 2.1.295 or later negotiate 2026-07-28.